**Checking SFTP and your account's shell before connecting Claude Desktop**

Being able to log in to a dev box is not the whole checklist. Its SSH server must also have SFTP turned on, and whichever shell your account is assigned there must execute commands that arrive over SSH. A machine that lacks either one does not meet the requirements for an SSH session, the Claude Desktop feature that runs Claude Code remotely while you work on your own computer.